Lucía is building an internal form where team leads at her university lab ask for their Claude workspace's traces to be sent to a shared collector. People keep pasting the two identifiers into the wrong boxes.

Her form calls the Claude API's beta endpoint Add a Telemetry Destination Workspace, which puts a workspace on the list of a telemetry destination, the target that spans are sent to. It takes two path parameters, both strings:

- `destination_id` is the ID of the destination and looks like `tdst_...`.
- `workspace_id` is the ID of the workspace to add and looks like `wrkspc_...`.

The destination comes first in the path:

```
POST /v1/organizations/telemetry_destinations/{destination_id}/workspaces/{workspace_id}
```

Because the prefixes differ, Lucía makes the form check for `tdst_` in one box and `wrkspc_` in the other before it sends anything.